An engineering manager wants a short report of what changed in a Confluence design document between two edits. He searches the API for a call that takes two version numbers and returns the differences.

That call doesn't exist. According to the reference in the confluence-api skill of Anthropic's claude-tag-plugins repository, the Confluence Cloud REST API has no diff endpoint. Comparing two versions means fetching both and diffing the bodies client-side, in his own code.

He finds the two version numbers with `GET /api/v2/pages/{id}/versions`, where `sort=-modified-date` puts the newest first. He then makes this request twice, once per number:

```
GET /api/v2/pages/{id}/versions/{versionNumber}
```

Each response is one historical version including its body, which gives his script the two texts to compare.